**My workflow ends in a desktop app**

*The job starts on a website, but the last steps happen in a native desktop application. Can Claude's browser use tool finish that part?*

Once a task leaves the browser and needs a full desktop, the computer use tool is the right pick. It gives Claude control of the whole desktop and works through screenshots and coordinates alone.

The browser use tool (`browser_toolset_20260801`) fits tasks that stay inside webpages and involve acting on them, or pages that build their content with JavaScript. It works with page structure (the accessibility tree, elements, forms, and tabs) as well as screenshots and viewport coordinates, all inside a browser your application runs. A native application falls outside that scope.